**Is watching invites enough to detect new joiners?**

*I trigger a welcome workflow whenever a Claude Enterprise invite flips to `accepted`. As far as I know, everyone has to come in through an invite.*

That belief misses a second route. A person becomes a member of a Claude Enterprise organization by accepting an invite or, where it is configured, through the organization's single sign-on. If your organization has single sign-on set up, accepted invites are not a complete record of arrivals. Read the member list in the Admin API too: `GET /v1/organizations/users` returns members with the most recently added first, and each record includes an `added_at` timestamp.